`runner.setMessagesParams()` combined with `runner.params.max_tokens` forms a retry loop for truncated output in the Claude TypeScript SDK's tool runner (beta). On a `"max_tokens"` stop reason, the code doubles the budget up to a ceiling. Because the call flags state as modified, the cut-off message isn't appended, and the same turn is sent again.

```typescript
const MAX_TOKEN_CEILING = 8192;

for await (const message of runner) {
  if (message.stop_reason === "max_tokens") {
    const current = runner.params.max_tokens;
    if (current >= MAX_TOKEN_CEILING) {
      break;
    }
    const doubled = Math.min(current * 2, MAX_TOKEN_CEILING);
    runner.setMessagesParams((params) => ({ ...params, max_tokens: doubled }));
  }
}
```

`break` ends the loop at the ceiling. Other turns change nothing, so automatic appending continues.